# Decision guide: four choices when setting up agents in Warp

Warp, an agentic development environment built on a terminal, lets users pick their preferred models and coding agents. This guide follows Anthropic's case study of the company.

**Which model?** A user who would rather not configure one can rely on "auto" mode, which defaults to Claude for coding tasks. Most such users land on Claude Opus, Sonnet or Haiku according to task complexity. When users want top intelligence, "auto-genius" mode defaults to Claude for coding tasks. Manual selection is also available.

**Which coding agent?** Warp has its own Warp Agent and also supports Claude Code. Olivia Johnston, Senior Product Marketer at Warp, said many customers want the flexibility to choose a favorite agent because they have invested in tooling and want to keep using what they already have. Teams that favor Claude Code can send it comments directly in the terminal through Warp's code review feature. Warp can also spawn Claude Code as a sub-agent to work in parallel across a codebase.

**Where to host cloud runs?** Oz, Warp's cloud agent orchestration platform, has three options: self-hosting, Warp's infrastructure, or a mix of the two. On Oz, a teammate who holds the right permissions can join an active session to watch and steer the agent.

**Will memory carry across agents?** This was a plan at the time of the case study. Warp intended to add a persistent memory layer to its cloud platform so agents don't start every task from scratch. Suraj Gupta, Engineering Lead for Agent Quality, described the aim: "Whether you're using Claude Code, our own harness, or another agent platform, your memories carry forward."